Anyone hoping to get money back for Claude usage in Amazon Bedrock should know that refunds are not offered for that usage. Additional assistance is available under a specific condition, namely that the customer has both a private offer and a direct contract with Anthropic covering the Bedrock usage. For such a customer, the person to contact is their Anthropic relationship manager.